A developer at an online language school has embedded full-page Zoom meetings on the school's site. She wants a side panel showing who the logged-in person is and who else is in the class, but she does not know which calls return that information.

She is using Client View, the full-page option of the Zoom Meeting SDK for Web, whose methods live on the `ZoomMtg` object. The zoom-meeting-sdk-web skill, part of the partner-built Zoom plugin in Anthropic's knowledge-work-plugins repository, lists two calls for this job. `ZoomMtg.getCurrentUser` delivers its answer through a `success` callback, and the user sits at `res.result.currentUser`. `ZoomMtg.getAttendeeslist({})` gets all attendees. The method name has a lowercase "l" in "list".

```javascript
// Get current user info
ZoomMtg.getCurrentUser({
  success: (res) => console.log(res.result.currentUser)
});

// Get all attendees
ZoomMtg.getAttendeeslist({});
```